**Translating one old permission into new ones**

A restaurant franchise group is replacing the secret behind a tool that reads across all its organizations. The developer's notes list a single permission on the old Admin API key, `read:org_audit`, and he needs to know what to tick for the new one.

The group's parent organization is enrolled in Centralized Management and includes a Claude Enterprise organization, so the new key is created on the API keys page of admin.claude.com, under **Identity and access**. When such a key replaces one with the `read:org_audit` scope, select these four scopes instead:

```
read:compliance_activities
read:compliance_user_data
read:compliance_org_data
read:rbac_groups
```

Creating a key there with Compliance API scopes takes a parent organization owner.

The tool also lists staff accounts, which calls for one more step. To read members, invites, or custom roles, also create a `read:members` key in each organization.